**Q: Our app is fairly ordinary. It isn't deep research, and it isn't latency-critical either. Which Claude model makes sense when nothing is extreme?**

Go with Claude Sonnet. Of Claude's three model families, Sonnet offers a balanced combination of intelligence, speed and reasonable cost, and that combination works well for most practical applications. It is the model to choose when you need balance. The other two families suit a single dominant priority: Claude Opus when intelligence comes first and you accept higher cost and moderate latency, and Claude Haiku when speed matters most. Since neither priority dominates in your app, Sonnet fits it.